Roughly 195k words separate two estimates of what a 1M-token Claude context window holds. The higher estimate, about 750k words, applies to models from before Claude Opus 4.7. The lower one is roughly 555k words, also expressed as 2.5M Unicode characters. A developer sizing a document set should use the lower figure for models on the current tokenizer, the one introduced with Claude Opus 4.7.